Fatima has just been made the first product lead at a nonprofit that matches volunteers with food banks. Ideas are scattered across meeting notes, and no plan has ever been written down. She wants to know what she must decide before one can be drafted.

The roadmap-update skill in Anthropic's Product Management plugin has an operation for building a roadmap from scratch, and it tells Claude to collect three inputs. One is the timeframe: a quarter, a half or a year. Another is the preferred format: Now/Next/Later, which groups work into committed, planned and directional items; quarterly columns; or OKR-aligned, which maps items to Objectives and Key Results. The third is the list of initiatives to include. If Fatima brings her ideas as a list and has a horizon and format in mind, she can answer all three after running `/roadmap-update`.